# Deciding Whether Military and Veteran Family Assistant Fits Your Situation

Military and Veteran Family Assistant, a connector in the Claude marketplace, is presented as an assistant for military and veteran families who are trying to find resources and access them. The questions below help a family judge whether it suits their needs.

**Do you live in the Hampton Roads region of Virginia?** If so, the connector has local resources for your area. It also carries programs that work from anywhere.

**Do you live somewhere else?** The programs that work from anywhere are the relevant part for you. The connector is currently in pilot, and Hampton Roads is the region for which it includes local resources.

**Do you want suggestions drawn from a list that has been checked?** The connector supplies Claude with a reviewed list of programs for military and veteran families.

**Is cost or signing in a concern?** The connector is free, and no sign-in is needed.

**Do you need something done on your behalf?** The connector does not fit that purpose, because it only looks things up.

**Are you trying to deal with the VA or the military directly?** The connector is neither of them, so using it is not the same as contacting them.

**Do you want to see what guidance Claude receives?** For this kind of request, Claude first loads notes from the connector's builders, and you can ask Claude what those notes say.